A chief operating officer at a software company is deciding which of her colleagues should hear about a search and market data add-on for Claude. She has one person who studies rankings, one who plans the blog, two who run campaigns and a small group responsible for growing sign-ups. She wants to know whether it was made for people like them.

The Semrush plugin in the Claude marketplace names its audience directly: "Built for SEO analysts, content strategists, marketers, and growth teams." SEO stands for search engine optimization. The four groups match her staff closely. The rankings specialist is the SEO analyst, the blog planner is the content strategist, the campaign pair are the marketers, and the sign-up group is the growth team. The plugin's subject matter fits those roles, since it covers keyword research, competitor analysis, traffic and market analytics, backlink analysis, domain analysis and PPC (pay-per-click advertising).